**I just added Anthropic's Customer Support plugin and I'm not sure what to type. I heard there are five slash commands. Is that right, and what are they?**

Five is correct. The plugin, from Anthropic's knowledge-work-plugins repository, has these slash commands, which you type at the start of a message followed by the issue or question:

- `/triage` for categorizing, prioritizing and routing a ticket
- `/research` for looking into a customer question across several sources
- `/draft-response` for writing a customer-facing reply
- `/escalate` for packaging an escalation
- `/kb-article` for drafting a knowledge base article from a resolved issue

Its README describes the plugin as turning Claude into a customer support co-pilot.